A data analyst at a coffee subscription company is asked to explain recent customer activity in numbers. She needs both the individual things that happened and rolled-up figures, and the data sits in Klaviyo.

Four tools in the Klaviyo plugin, listed in the Claude marketplace, deal with events and metrics:

```
get_events
get_metrics
get_metric
query_metric_aggregates
```

For events there is one tool, `get_events`. Metrics have three: the plural `get_metrics`, the singular `get_metric`, and `query_metric_aggregates`, whose name points to the aggregated figures that she wants. It is the only one of the plugin's 24 tools that begins with `query_`. The listing describes the data as "real-time Klaviyo data" and says that users can ask for performance summaries, so she puts her question in chat after selecting "Add to Claude" on the Klaviyo listing.